**Rerunning half the command after a fix**

A tutoring marketplace's developer changes a file in `config/` for a Claude Enterprise MCP tunnel on Docker Compose and runs the recreate command from the deployment directory:

```bash
docker compose stop tunnel-client &&
  docker compose up -d --force-recreate mcp-proxy tunnel-client &&
  sleep 5 && docker compose logs mcp-proxy
```

He scans the printed proxy log for `mcp-proxy listening`, the line that passes the proxy check, and it isn't there. His instinct is to fix the file and bring up only the proxy.

The recovery has a set order. First, he keeps the host from taking requests:

```bash
docker compose stop tunnel-client
```

Next, he corrects the error. Last, he repeats the full recreate command, not a part of it, and looks again for `mcp-proxy listening`. The tunnel client's log gets its own check after that.